**I've had scripts hitting the Usage and Cost API for a while now, and someone told me Anthropic shut it off when the new analytics API launched. Do I need to rewrite everything today?**

It was not shut off. When Anthropic released the Usage and Cost Analytics API in beta on October 29, 2026, it marked the older Usage and Cost API as legacy, along with the usage and cost report endpoints of the Claude Enterprise Analytics API. All of them remain supported, according to that announcement. When you do move your scripts, Anthropic's docs show how to migrate to the new API, which reports token usage and cost for Claude Console and Claude Enterprise through the same endpoints.